A live-captioned language-practice app streams dialogue from claude-haiku-5-5 and assumes that each block position is used only once. On the occasions when a backup model takes over after a refusal, the app reports a duplicate position and stops.

The assumption fails when a streamed request uses server-side fallback together with Resumable Messages (Claude API beta, header `resumption-2026-10-08`). The block that the refusing model left unfinished closes with this marker:

```text
incomplete: true
```

The app should leave that block out and remove it from the display. The `fallback` block, which marks the switch to the other model, then takes the dropped block's `index`. A repeated `index` at this point is therefore normal. Complete blocks from the model that refused are unaffected and stay in `content`.